The FedRAMP Secure Configuration Guide is an Anthropic document that customers can use to configure their Claude for Government product in a secure manner. With the July 7, 2026 launch of Claude Code and Claude Cowork in Claude for Government Desktop, Anthropic said it was publishing the guide as a public-facing document, for security teams evaluating the desktop deployment.